A thrift-store chain writes item descriptions with the Claude API, and its owner balks at the price of testing every speed idea. The developer also wonders how often she must check back once testing begins.

In a measured latency search, which weighs many changes on an eval, the budget for measuring is set in dollars and time and can fund either of two things: the whole plan, or a smaller plan that states what it leaves out. The developer offers both, and the owner picks the smaller one. From then on she returns for approval only if the plan outgrows what was approved, and she brings a list of what fits and what would be left out. If that happens while nobody is available to approve, she cuts the plan to fit the approved budget and says so in the report.